**Q: Which endpoints are named in the advisor tool's data handling terms? Is it a long list?**

It has one entry: `/v1/messages` with the `advisor` tool. That means a Messages API request carrying the advisor tool, the beta feature through which an executor model asks a higher-intelligence advisor model for guidance mid-generation.

Two terms are attached to that endpoint:

- **Zero data retention:** eligible, with restrictions for Covered Models. Models in that group, such as Claude Opus 5.6, require 30-day data retention unless the organization qualifies to use them with zero data retention.
- **HIPAA:** not eligible.

The zero data retention entry adds that advisor model output is returned in the API response and that nothing is stored server-side afterward.